**Q: We have spare servers and would like Claude Managed Agents sessions to run on them. Which setting on the agent controls that?**

It's possible, but the agent isn't where you set it. In Claude Managed Agents (beta), the location is configured in the **environment**, the configuration for where sessions run. An environment offers two kinds of sandbox: a cloud sandbox that Anthropic manages, or a self-hosted sandbox on your own infrastructure. Your servers fall under the second kind. The agent covers different things, namely the model, system prompt, tools, MCP servers and skills. A session, meaning a running agent instance performing a task, then runs within the environment that you set up.